The router in a wind-farm maintenance scheduler labels each model change "up" or "down" by comparing version numbers. It marks Claude Fable 5.1 to Claude Opus 5.5 as up, and the developer expects the reasoning to carry over.

For preserved thinking on Claude Platform, direction depends on readability. A downgrade is any switch to a model that cannot read the `thinking` blocks (saved reasoning) of the model that came before. Claude Fable 5.1 to Claude Opus 5, Claude Fable 5 or Claude Opus 5.5 all qualify, and so does Claude Opus 5.5 to Claude Sonnet 5.5.

On a downgrade the unreadable blocks are dropped for that request with the reason `model_binding_mismatch`. The call returns 200 whether `prefix_mismatch_behavior` is `"error"` or `"drop_block"`, because the model check has no error setting. The scheduler should classify switches by model pair and send the preserved-thinking beta header to have the drops reported.